A marketer who has written one whitepaper and needs social, email and podcast versions of it does not have to begin from a blank page for every channel. That job, reshaping an existing blog post, whitepaper or presentation for several platforms and audiences while holding the central message and brand voice steady, is a content-repurposing task for Claude on Claude.ai. The marketer remains responsible for the ideas and the strategy behind them. Claude contributes the channel-by-channel changes to format and tone.